A finance analyst says she attached a budget file to her chat in Claude for Excel. The support engineer opens that turn's trace in the OpenTelemetry backend, sees no sign of an attachment, and suspects the record was lost.

It is stored elsewhere. In Claude for M365, each file that a user attaches produces a `file.upload` span whenever the collector receives spans, with either Claude Enterprise sign-in or a direct-provider deployment. That span is a separate root with its own trace ID, so it never appears inside the tree under `agent.query`, the turn's root span.

To match it to a turn, correlate by `session.id` and timestamp. The timestamp is needed because one `session.id` can cover several chats. With a Claude account or Claude for Government sign-in, the span also carries `user.email`. An upload still in progress when the task pane closes or reloads is not sent.